A Message Batch, the group of Messages API requests submitted together to the Claude API's Message Batches API, has two size limits. It can contain up to 100,000 requests, and it can be up to 256 MB in size. Both figures apply per batch, so one submission to `POST /v1/messages/batches` has to fit within the request count and within the size cap.